Inside the watering tool of a greenhouse controller, a developer put a handler meant to log cases where Claude Opus 5.6 sends broken JSON. The log stays empty, even on a day when the agent crashed with `ValueError`.

The controller uses the Claude API's Python tool runner, `client.beta.messages.tool_runner(..., stream=True)`, with a tool declared through `@beta_tool(eager_input_streaming=True)` so its input streams as generated. When that streamed input cannot be parsed, the runner never calls the tool function, which explains the silent log and means the watering code did not run on that input. The failure surfaces as a `ValueError` while the per-turn stream is being iterated.

Logging belongs around the loop:

```python
try:
    for stream in runner:
        for event in stream:
            ...
except ValueError:
    ...  # log, then start a new runner from mirrored history
```